A developer debugging an admin script wants to see which filters each list call sent to the Claude API. In her traces, some calls show their query string and others show nothing, including one that she knows filtered by email address.

The attribute in question is `url.query` on the Anthropic SDK's OpenTelemetry request spans. It holds the URL's query string, limited to the query parameters that the endpoint defines. Other parameters are not included, and when there are none to record, the attribute is absent.

A second condition explains the email call. In metadata-only mode, `url.query` is absent when the query has a sensitive parameter, such as `email`. The whole attribute is left out in that case, not just the one parameter. A missing `url.query` therefore doesn't prove that the request had no query string, and she checks whether metadata-only mode is on before drawing that conclusion.